**Two seconds or no wait for plugin and settings-file MCP servers**

Consider a Claude Agent SDK session with no stdio, HTTP, or SSE server in `options.mcpServers`, and an MCP server from a plugin or settings file that has no cached tool list and no `permissionPromptToolName` tool. The first turn gives it up to 2 seconds when tool search (for large tool sets) is turned off, missing from the model, or when `ANTHROPIC_BASE_URL` targets a gateway and `ENABLE_TOOL_SEARCH` is unset. Otherwise there is no wait, unless it sets `alwaysLoad: true` or, from v2.1.284, is a named server, such as one with tools listed in `allowedTools`.